**`ActionButton` text, title and loading state**

`ActionButton`, the TypeScript component that renders one-click actions in the Actions Specification (v2) of the Claude Agent SDK email-agent demo, takes its visible text from `action.label` and sets its `title` attribute to `action.description`. Both values come from the action instance, which is the filled-in action that the agent created. While the optional `loading` prop is true, the button is disabled and "..." replaces the label.

```typescript
<button
  onClick={() => onExecute(action.instanceId)}
  disabled={loading}
  title={action.description}
>
  {loading ? "..." : action.label}
</button>
```